The XMemo plugin for Claude, listed in the Claude marketplace as a user-owned memory shared across AI tools, includes six skills. They are `audit-progress`, `brainstorm`, `checkpoint`, `distill-session`, `get-started`, and `handoff-work`. The plugin ships them together with the Xmemo connector, which connects to xmemo.dev, and a set of hooks.